**I'm evaluating item for our account managers. What kinds of CRM information does it actually bring into Claude, and what is that supposed to help with?**

According to item's listing in the Claude marketplace, it connects live context from seven kinds of CRM (customer relationship management) data: contacts, companies, deals, lists, saved views, notes, and relationship history. The listing gives three purposes for that connection. Your assistant can answer account questions, it can find the right records, and it can help move work forward. All three are meant to happen, in the listing's words, "without jumping between tabs."